# Planning an audit log for agents that call your MCP server

When agents in Claude Managed Agents obtain tokens through workload authorization grants (beta, available by request), each grant is a JWT signed by Anthropic that describes the caller. An operator who logs every token issued has to choose which claims to record and how much weight each one can bear.

Start with who sets each value. Anthropic sets `iss`, `sub`, `tenant`, `workspace`, `agent_id` and `platform`, along with `iat`, `nbf`, `exp` and `jti`. The customer, meaning the organization that runs the agents, sets `nickname`, `scope` and `aud_tenant`. The `aud` claim is taken from your own server's metadata.

| Log column | Claim | What to know |
| --- | --- | --- |
| Customer | `iss` | A URL that ends in an opaque ID, which `tenant` repeats |
| Agent identity | `sub` | Built from `tenant` and `agent_id` |
| Workspace | `workspace` | The workspace that the session runs in, such as `wrkspc_01JwQvzr7rXLA5AGx3HKfFUJ` |
| Label | `nickname` | The agent's name, cut to 64 characters |

With the tenant `iss_abcdefghijklmnopqrstuv` and the agent `agent_011CYm1BLqPXpQRk5khsSXrs`, `sub` reads:

```text
wimse://identity.anthropic.com/issuers/iss_abcdefghijklmnopqrstuv/agent/agent_011CYm1BLqPXpQRk5khsSXrs
```

Two details affect how people read the log. First, the label column must allow empty values, because `nickname` might be absent. A label such as "Ticket triage" helps a reader, but an agent is identified by `iss` and `sub` together, and `nickname` must not be used for authorization.

Second, `agent_id` normally names the agent that makes the call, with an exception. For an inline agent or an outcome evaluation, it contains the ID of the session's agent, so those calls appear in the log under that ID.